**Coming from APIs where I always had to request each page by hand. Does the Claude library for .NET make me do that for list calls too?**

Not unless you want to. List results in the Anthropic C# SDK have a `Paginate` method that fetches further pages as they are needed. It returns an `IAsyncEnumerable`, .NET's asynchronous sequence type, so an `await foreach` loop visits every item across all pages:

```csharp
using System;

var page = await client.Messages.Batches.List(parameters);
await foreach (var item in page.Paginate())
{
    Console.WriteLine(item);
}
```

In this snippet `client` is an `AnthropicClient` and `parameters` holds the params for the list call. Pick `Paginate` whenever you care about the items rather than the page boundaries. For control over when each page is requested, the SDK offers `Items`, `HasNext` and `Next`.